To see when a Claude API key was last used or what it has cost, check the **Last used at** and **Cost** columns on the API keys page of the Claude Developer Console, where any column can be sorted. For usage or spending grouped by API key, open the Console's Usage or Cost page. These options date from December 4, 2024.